# Troubleshooting: MCP Feature Removal Did Not Match the Twelve-Month Expectation

These entries are for implementers who track a Deprecated feature of the Model Context Protocol (MCP) core specification. The minimum deprecation window is the time a feature must stay Deprecated before removal is allowed.

**Symptom: the window ended, yet the feature is still in the specification.**
Nothing has gone wrong. MCP does not remove a feature automatically when its window closes, and a feature may remain Deprecated with no end date. The guidance for that state still applies, so new implementations should not adopt the feature.

**Symptom: you cannot tell whether the feature was removed.**
Look under the "Removed" heading in `changelog.mdx`, and check the deprecated registry at `docs/specification/draft/deprecated.mdx`. A removal is recorded in both. Your SDK is not a reliable signal, because removal from the specification does not oblige an SDK to drop the feature. The SDK's own revision-support policy sets that timeline.

**Symptom: the earliest removal comes less than twelve months after deprecation.**
This points to expedited removal, the exception for a feature that poses an active security risk. Even then, no fewer than ninety days may pass between the feature becoming Deprecated and its earliest removal.

**Symptom: a feature has a suspected vulnerability, but its window is unchanged.**
Suspicion does not meet the bar. For expedited removal, the vulnerability needs a published security advisory or documented exploitation in the wild, and it must also lack any in-place mitigation. A flaw that can be mitigated in place leaves the twelve-month minimum intact.